# `createMcpExpressApp()` in the MCP Apps quickstart

`createMcpExpressApp()`, imported from `@modelcontextprotocol/sdk/server/express.js`, returns an Express app with JSON parsing and localhost protection built in. The JavaScript quickstart server for MCP Apps (interactive UI that an MCP server renders inside a Claude conversation) uses it and listens on `127.0.0.1`, at the port in the `PORT` environment variable or 3000 by default. The `app.listen` callback checks `err`, because Express 5 reports a taken port there instead of throwing.

```js
import { createMcpExpressApp } from '@modelcontextprotocol/sdk/server/express.js';

const app = createMcpExpressApp();
const PORT = Number(process.env.PORT ?? 3000);
app.listen(PORT, '127.0.0.1', (err) => {
  if (err) { console.error(`failed to listen on ${PORT}: ${err.message}`); process.exit(1); }
  console.log(`quickstart-server listening on http://localhost:${PORT}/mcp`);
});
```